Where the agent loop runs is what separates Anthropic's two agent products. For a local prototype with the loop in your own process and on your own infrastructure, the fit is the Claude Agent SDK (`claude-agent-sdk`), a library. For production with Anthropic hosting the loop and sandbox, the fit is Claude Managed Agents, which is built on the beta sessions and events API rather than on that library. The products are distinct but complementary, so a project can start on the first and ship on the second.